**Q: I've been reading the claude-cookbooks Chief of Staff example. Am I right that its sample forecast report sends readers to a different agent if they want deeper numbers?**

Yes. The sample Q2 2024 financial forecast for TechStart Inc, the made-up company in the Chief of Staff agent example of Anthropic's claude-cookbooks repository, ends by pointing readers to the financial-analyst agent. Its closing note reads: "This report was generated using current financial data and company metrics. For detailed analysis or specific scenarios, consult with the financial-analyst agent." The referral covers two cases, detailed analysis and specific scenarios, and it appears directly after the report's financial health score.